Reviews running 50% faster, and still aligned with the team's standards, was a customer result that Anthropic reported on May 19, 2026 for a document quality check agent. Every review is graded against the company's internal guidelines through outcomes, the rubric-based grading feature in Claude Managed Agents. The company that built this agent on Managed Agents is Wisedocs.